**Q: Counter stored as `iteration:` in my plugin's settings file. How do I bump it by one from bash?**

A: Read the field, add one, and write the line back through a temp file. The plugin-settings parsing reference in the plugin-dev toolkit for Claude Code shows this for `.claude/plugin-name.local.md`. `$FILE` is the file's path, and `$FRONTMATTER` is the YAML between its `---` markers.

```bash
CURRENT=$(echo "$FRONTMATTER" | grep '^iteration:' | sed 's/iteration: *//')
NEXT=$((CURRENT + 1))

TEMP_FILE="${FILE}.tmp.$$"
sed "s/^iteration: .*/iteration: $NEXT/" "$FILE" > "$TEMP_FILE"
mv "$TEMP_FILE" "$FILE"
```

`grep` and `sed` pull out the current value, and shell arithmetic computes `NEXT`. The second `sed` rewrites the `iteration:` line into the temp file, which `mv` then moves over the original.